**The path of one request through the Anthropic C# SDK**

A call from .NET to the Claude API passes through five stages, and each has a counterpart in the Anthropic C# SDK.

*The library.* The SDK gives C# applications convenient access to the Claude API and includes `IChatClient` integration. It is distributed on NuGet, installs with `dotnet add package Anthropic`, and requires .NET Standard 2.0 or later.

*The destination.* An `AnthropicClient` object sends requests to a base URL. The default is `"https://api.anthropic.com"`, and either the `BaseUrl` property or the `ANTHROPIC_BASE_URL` environment variable replaces it.

*The workspace.* This stage applies to some keys only. When the API key is a personal or service account key scoped to the organization, the request has to carry the workspace ID in the `anthropic-workspace-id` header. The SDK has a per-request option for selecting the workspace.

*The request body.* A `MessageCreateParams` object describes what to send, and `client.Messages.Create` sends it without streaming.

*The reply.* The returned message keeps its output as a collection of blocks in `message.Content`. Calling `TryPickText` on a block hands back a text block when there is one, and its `Text` property holds the words.

The last two stages look like this in code:

```csharp
using System;
using Anthropic;
using Anthropic.Models.Messages;

AnthropicClient client = new();

MessageCreateParams parameters = new()
{
    MaxTokens = 1024,
    Messages = [new UserMessageParam { Content = "Hello, Claude" }],
    Model = Model.ClaudeOpus5_6,
};

var message = await client.Messages.Create(parameters);

foreach (var block in message.Content)
{
    if (block.TryPickText(out var textBlock))
    {
        Console.WriteLine(textBlock.Text);
    }
}
```

The `if` inside the loop means that only text blocks are printed.